An engineering lead at a robotics startup is about to share designs with a larger company. Their confidentiality agreement lets the company's staff keep using whatever they remember afterward, and he wants to know how far that should reach.

This kind of term is a residuals clause, and the `triage-nda` skill in Anthropic's legal plugin tells Claude to check for it when screening an NDA (non-disclosure agreement). The skill's position is that an NDA should have no residuals clause, or else a narrowly scoped one. Narrow means two things: the clause is limited to information retained in the unaided memory of individuals, and it does not apply to trade secrets or patented information.

A clause that reached the startup's trade secrets would miss that standard. The skill separately lists a broad residuals clause, one that effectively creates a license to use confidential information, as grounds for full legal review.